**`org:admin` scope in SDK calls for Enterprise Frontier Safeguards**

`org:admin` is the scope that an access token must carry for any Admin API request that manages customer-owned storage. That feature of Enterprise Frontier Safeguards (EFS, in beta) keeps a workspace's Sealed Safety Data in a bucket in your own cloud account. The requirement is the same in the Anthropic Java, PHP, Ruby and Rust SDKs, and it covers registering, checking and attaching the bucket alike. The scope alone is not enough, because the token's account also has to hold the admin role.